On the night shift, a supervisor watches a press stop mid-cycle. He has Claude open with the Claude for Manufacturing plugin installed, and he cannot remember which skill handles a stoppage that also needs to show up in the morning numbers.

He does not have to name it. The plugin's `breakdown-to-next-report` skill is meant to be used when someone says any of these:

- "run the breakdown chain"
- "a machine went down"
- "diagnose this and get it into the report"
- "breakdown to next report"

So "a machine went down" is enough. The plugin, published in Anthropic's anthropics/claude-plugins-official repository, is designed so that a person describes what they need and the right skill picks it up. This one runs from the breakdown through diagnosis to the next production report's downtime log and exceptions.